**Reasons to move from reactive to proactive debugging**

Some teams want errors found before anyone has noticed them, without spending time searching logs or sitting through debugging sessions. They may also want every fix explained in detail, checked in a pull request ahead of merging, and followed by further automatic runs that pick up new issues. These five gains (proactive monitoring, time savings, clear documentation, a review process and continuous improvement) are what the Claude with Amazon Bedrock course credits to automated debugging with Claude.